Step 4 of Anthropic's single-agent-loop-kit skill says that a subagent called as a tool should be told who it is talking to: another agent calls it, and it never speaks to the user. That text can come from one shared file and be added when the tool calls the subagent. Lines in the subagent's own prompt that give it a persona, greetings or a way of addressing the user are taken out, since they contradict the notice and can end up inside the conclusion. Apart from that, the prompt stays as its owner wrote it.